Does your IAM principal have the IAM permissions it needs? Do you hold the Admin role in the Claude Console? Has your organization been given access to the feature? On Claude Platform on AWS, three yes answers mean you meet the requirements to start setting up Enterprise Frontier Safeguards (EFS), which is currently offered as a beta.